**Questions and answers: Zoom Virtual Agent web methods**

*Where does this list of methods come from?*
It comes from the Zoom plugin, a partner-built Claude plugin for planning, building and debugging Zoom integrations, kept in the GitHub repository anthropics/knowledge-work-plugins. The plugin's virtual-agent skill has a web reference page on lifecycle and events for Zoom Virtual Agent, at `partner-built/zoom-plugin/skills/virtual-agent/web/concepts/lifecycle-and-events.md`.

*How many methods does the skill list for the web?*
There are eight: `close()`, `endChat()`, `hide()`, `show()`, `ChangeCampaign(id, channel?)`, `updateUserContext()`, `waitForInit()` and `waitForReady()`.

*Which of them is shown with arguments?*
Only `ChangeCampaign(id, channel?)` is. It takes an `id`, and the question mark indicates that its second argument, `channel`, is optional. The other seven are written with empty parentheses.

*Is the capital C in `ChangeCampaign` how the skill writes it?*
Yes. The skill lists that name with an initial capital C, unlike the other methods. Names such as `endChat()`, `updateUserContext()` and `waitForReady()` all start with a lowercase letter.

*Are `waitForInit()` and `waitForReady()` two entries or one?*
The skill lists them as two separate methods among the eight.